To make a gym's class-booking assistant answer faster and cost less, a contractor plans to use Claude Opus 4.7 with a lower work setting on Microsoft Foundry (hosted on Azure). The setting she means is effort, the parameter that decides how many tokens Claude spends per response. Her model choice needs to change, though.

On the Azure hosting, effort is listed only for the Messages API and for seven models: Claude Opus 5.5, Claude Opus 5, Claude Opus 4.8, Claude Sonnet 5.6, Claude Sonnet 5.5, Claude Sonnet 5 and Claude Haiku 5.5. That is fewer than on Microsoft Foundry (hosted on Anthropic), which does include Claude Opus 4.7 along with Fable and Mythos models. Staying on Azure, she picks one of the seven, sets `output_config.effort` to `low` on each request, and evaluates it on real booking questions before deploying.